**`Exit and stop tasks` with a workflow in progress**

`Exit and stop tasks` in Claude Code ends a running dynamic workflow, a script that orchestrates many subagents, together with the session. The same thing happens when `Move to background and exit` wasn't offered. Claude Code keeps the run's saved results under that session's directory in `~/.claude/projects/`. To continue, resume the session from your shell and then ask Claude to relaunch the workflow:

```bash
claude --resume
```

A fresh session gives Claude no earlier run to relaunch, so the workflow starts over.